Someone who wants Claude to create automations, segments, or emails in a Customer.io workspace, analyze how campaigns performed, or manage customer data there can do so through a connector in the Claude marketplace. Claude reaches the person's Customer.io accounts and workspaces over OAuth, with permission to read, write, and delete. The marketplace lists this integration under the name Customer.io.